To have stale content pruned from a long-running agent's transcript on the Claude API, a request needs three pieces: the SDK's beta namespace `client.beta.messages.*`, the beta value `context-management-2025-06-27`, and a strategy placed in `context_management.edits`. The last piece looks like this when clearing thinking blocks:

```json
{"context_management": {"edits": [{"type": "clear_thinking_20251015"}]}}
```

Together they enable context editing, a beta feature.